Spend totals for a Claude app eval come out too low if they leave out attempts that were billed and then failed, such as a completed model call followed by a grader crash. Billed-but-failed spend counts as spend. To make it countable, the runner copies `usage` and `model` onto the attempt's error row in the errors sidecar whenever the call finished.